**Q:** Two Inference hooks config records show the same `webhook_url`. Safe to conclude the endpoint didn't move?

**A:** No. In the `inference_hooks_config_updated` activity from the Claude Compliance API (`GET /v1/compliance/activities`), `webhook_url` shows only the scheme and host, for example `https://hooks.example.com`. Read `webhook_url_changed` instead. It records whether the update changed the endpoint address, including a port, path or query that `webhook_url` does not show.

The field is null or absent in two cases. One is the record written when the organization's Inference hooks setting was turned on, which sets `enabled` to false and changes no address. The other is activities recorded before this field was set on every save.